Three scripts run a language school's Claude Console organization, and all share one Console Admin API key. One collects activity events, one sends invites to new teachers, and one sets up non-human identities for batch jobs. The developer wants to know whether a single credential suits all three.

The alternative credential is a short-lived token with the `org:admin` scope. Both manage the whole organization, but they diverge in three places:

* Reading the Compliance API's Activity Feed takes the key; a token can't do it. The key must have been created after the Compliance API was enabled.
* Managing service accounts and federation takes the token.
* Sensitive actions, such as inviting members, are by default open to a token alone.

So the events script keeps the key, while the invite and identity scripts move to an `org:admin` token.